**Handover memo: taking over as operator of an MCP tunnel stack**

You are inheriting the tunnel stack, meaning cloudflared (Cloudflare's connector) and Anthropic's proxy, that lets Claude Managed Agents and the Messages API reach our private Model Context Protocol (MCP) servers. MCP tunnels on Claude Platform are a research preview, offered with no uptime, support or continuity commitment.

**Duties that fall to our organization**

- Answer for all content and traffic crossing the tunnel, and comply with applicable third-party acceptable-use policies, Cloudflare's among them.
- Follow the deployment guidance for MCP tunnels.
- Protect tunnel tokens and TLS private keys.
- Manage the server certificate and renew it ahead of its expiry.
- Configure OAuth on every MCP server.
- Restrict network access for the proxy and for the MCP servers.
- Notify Anthropic if we suspect a breach.

The third item deserves the most care. An attacker who gets the tunnel token and also one TLS private key could impersonate our proxy and read MCP request payloads. Handle both as high-value secrets.

**When you have to build another stack**

If tunnels are new to you, run the quickstart before configuring anything for production. It pairs Docker Compose with a sample MCP server and is the shortest path to a working tunnel. After that, install with the Anthropic Helm chart on a Kubernetes cluster, or with Docker Compose on a single VM or for local testing.

Setup also has to authenticate. Programmatic access through Workload Identity Federation suits an environment with an OIDC identity provider, such as a Kubernetes cluster, cloud IAM or SPIFFE. Manual credentials suit an environment without one, and they also suit testing.